**My Claude Code requests go through our company's LLM gateway with a key that IT gave me. Am I still using up my claude.ai plan limits?**

No. As long as a gateway credential variable or `apiKeyHelper` is active in Claude Code, each request authenticates with that credential and not with your claude.ai subscription login. Since the subscription isn't on those requests, its usage limits don't apply to them.

The credential is what decides this, and the gateway address alone doesn't. If you've set only `ANTHROPIC_BASE_URL`, the variable that points Claude Code at the gateway, and have no gateway credential or company sign-in, a saved claude.ai login remains the active credential and the subscription's limits still count.